**My agent called a custom tool and nothing ever came back. What should I look at first?**

*I run my own worker for Claude Managed Agents, and the conversation just stopped after a tool call.*

Look at the session's status and its stop reason. In Claude Managed Agents (beta) with a self-hosted sandbox, the sign of a custom tool call that never returns is a session sitting `idle` with a stop reason of `requires_action`. That combination means the call is waiting on your side: it needs your tool confirmation, or no worker or client serves the tool.

One lookalike is worth ruling out. The same `idle` and `requires_action` pair, with no error event and appearing shortly after a worker claimed the session, points to a memory store that the worker could not mount.